**I'm drawing up an architecture list for Claude Managed Agents on Amazon Bedrock. Which AWS services belong on it, and what job does each do?**

Put three on the list for this beta:

1. **Amazon Bedrock AgentCore Runtime** runs the agent's built-in tools in your AWS account. Every session gets a container of its own.
2. **Amazon Bedrock AgentCore Gateway** is where agents get their MCP tools.
3. **Amazon EventBridge Scheduler** can start sessions on a schedule.

A weekly report agent could use all three. EventBridge Scheduler starts the session, AgentCore Runtime runs the built-in tools in that session's container, and an AgentCore Gateway supplies the MCP tools the agent calls. The built-in tools can also run in a sandbox on your own machine, a choice you make for each session.